**Is the Claude model name identical on every cloud when counting tokens? I'm moving a script from Microsoft Foundry to Amazon Bedrock.**

No, and your move is the case where it changes. For the Claude API beta count_tokens endpoint, the Amazon Bedrock example request puts `anthropic.` in front of the model ID. The examples for Microsoft Foundry, Claude Platform on AWS and Google Cloud (Anthropic managed) use the bare name.

| Platform | `model` value in the example |
|---|---|
| Amazon Bedrock | `anthropic.claude-opus-5-5` |
| Claude Platform on AWS | `claude-opus-5-5` |
| Google Cloud (Anthropic managed) | `claude-opus-5-5` |
| Microsoft Foundry | `claude-opus-5-5` |

So change `"model": "claude-opus-5-5"` to `"model": "anthropic.claude-opus-5-5"` in your script. Being on AWS isn't what triggers the prefix, since Claude Platform on AWS stays unprefixed.